A toolset-wide default rarely suits every tool equally. In the Claude Managed Agents beta you can keep one permission policy for a whole toolset and single out particular tools for different handling. The blanket rule goes in `default_config.permission_policy`, and the exceptions go in the toolset's `configs` array as pairs of `name` and `permission_policy`. This works for `agent_toolset_20260401` and for `mcp_toolset` entries alike; for an MCP tool, use the name exactly as its server reports it.

```python
{
    "type": "agent_toolset_20260401",
    "default_config": {"permission_policy": {"type": "auto"}},
    "configs": [{"name": "bash", "permission_policy": {"type": "always_ask"}}],
}
```